# Design note: a triage service using adaptive thinking on Microsoft Foundry

**Goal.** The service sorts incoming tickets, most of them routine and some of them hard. Claude's adaptive thinking suits that mix, because Claude decides per request whether to reason, and no token budget is needed.

**Platform.** We call the Messages API on Microsoft Foundry (hosted on Anthropic). Adaptive thinking there spans Claude Sonnet 5.6, 5.5, 5 and 4.6; Claude Haiku 5.5; Claude Fable 5.2, 5.1 and 5; Claude Mythos 5.2, 5.1 and 5; and Claude Opus 5.6, 5.5, 5, 4.8, 4.7 and 4.6. Claude Models on Google Cloud (Google managed) carries an identical list, so whichever model we pick is listed for the feature on both.

**Candidates.** We will test Claude Haiku 5.5, Claude Sonnet 5.5 and Claude Fable 5.2, each with `thinking` set to `{"type": "adaptive"}`. The response parser accepts replies with or without thinking blocks.

**Controlling depth.** Effort is the calibrated level that steers thinking. If routine tickets draw too much reasoning, we reduce effort. Rewording the prompt is rejected as the control, because on all three candidate models prompt instructions are an unreliable way to cut thinking. Each change is measured on the same sample of tickets, comparing `thinking_tokens`, latency and answer quality.

**Data handling status, for the record.** Adaptive thinking qualifies for zero data retention (ZDR), subject to restrictions on Covered Models, and it is eligible under HIPAA. The endpoint to which both statuses apply is `/v1/messages`.